Before installing a package that extends Claude, a user can ask three things: what will it tell Claude to do, what will it reach with my accounts, and will it execute code? In a Claude plugin, the skills and commands supply the instructions Claude follows, and the connectors access outside services through whichever account the user connects. Code execution comes from the plugin's agents and hooks, from any local connector, and from any mod it includes.